Ben's repository sets a flag that cuts Claude Code's nonessential network traffic. When a teammate opens the same repository in a session running in Anthropic's cloud, the flag appears to do less than Ben expected.

Claude Code 2.1.327 (November 17, 2026) changed Anthropic-hosted cloud sessions to ignore more of a repository's flag and plugin delivery settings. In particular, a repository's `CLAUDE_CODE_DISABLE_NONESSENTIAL_TRAFFIC` now acts at most as `DISABLE_TELEMETRY` in those sessions.

For Ben, that sets the ceiling: in an Anthropic-hosted cloud session, the repository's flag can have the effect of `DISABLE_TELEMETRY` and nothing beyond it. The change was stated for Anthropic-hosted cloud sessions and for settings that come from the repository. He should also not assume that the repository's other flag or plugin delivery settings take effect there.